Moving into a freshly copied Claude Code conversation became a single click in v2.1.216: clicking the copy's name sent the current session to the background and opened agent view, the research-preview session list, in the copy's session. The name sat in one line beside the copy's state and the session ID that `claude attach` takes, with no mention of the inherited permission mode. The endings `runs in the origin tree` and `edits this checkout` appeared only for a copy running in the main working tree or editing your open checkout. This line is the `/fork` confirmation, which older versions printed on multiple lines with nothing to click.